Checking that each IAM role matches the CloudFormation template is your job when you use your own tooling to set up an Amazon S3 bucket as customer-owned storage for Enterprise Frontier Safeguards, which is in beta. The comparison covers two things for every role: its trust policy and its permissions. You have to do it yourself because neither one is read by the Claude Console's **Test setup** check.